**Q: I've run sites before, and I recall the lead investigator having 24 hours to tell the sponsor about a serious adverse event. Does the clinical-trial-protocol skill match that?**

It does. In the Section 10.5 guidance of Anthropic's clinical-trial-protocol skill (anthropics/healthcare repository), the Principal Investigator (PI) reports serious adverse events (SAEs) to the sponsor within 24 hours and to the institutional review board (IRB) per its timeline.

The guidance also makes the PI responsible for conducting the study per protocol and for regulatory compliance with 21 CFR 50, 56, 312/812 and ICH-GCP. The remaining duties are IRB submissions and approvals, informed consent, participant safety, data accuracy, staff supervision and training, study supplies accountability, availability for FDA inspections and protocol deviation reporting.